# Primary Skill Versus Chained Skills in the Zoom Plugin's Example Router

Two functions in the example `zoom-general` router, from the partner-built Zoom plugin in Anthropic's knowledge-work-plugins repository, choose from the same 22 `SkillId` values but work differently. Both read signals, the boolean flags that keywords in the prompt switch on.

The values are `zoom-general`; the meeting skills `zoom-meeting-sdk`, `zoom-meeting-sdk-web` and `zoom-meeting-sdk-web-component-view`; the video skills `zoom-video-sdk` and `zoom-video-sdk-web`; the MCP skills `zoom-mcp` and `zoom-mcp/whiteboard`; the event skills `zoom-webhooks` and `zoom-websockets`; and `zoom-rest-api`, `zoom-oauth`, `zoom-apps-sdk`, `zoom-rtms`, `zoom-team-chat`, `contact-center`, `virtual-agent`, `phone`, `rivet-sdk`, `probe-sdk`, `zoom-ui-toolkit` and `zoom-cobrowse-sdk`.

**`pickPrimarySkill` returns exactly one skill** and stops at the first match. Its opening checks are a hard guardrail that keeps SDK embed and custom-video requests from falling back to REST:

```ts
if (s.meetingCustomUi) return 'zoom-meeting-sdk-web-component-view';
if (s.meetingEmbed && !s.customVideo) return 'zoom-meeting-sdk-web';
if (s.meetingEmbed) return 'zoom-meeting-sdk';
if (s.customVideo && !s.meetingEmbed) return 'zoom-video-sdk-web';
```

**`buildChain` accumulates supporting skills** in a `Set`, applying every rule that fits:

| Condition | Added to the chain |
|---|---|
| Primary is `zoom-meeting-sdk-web-component-view` | `zoom-meeting-sdk-web` |
| OAuth, REST API, MCP, webhooks, websockets, phone, team chat or virtual agent signal | `zoom-oauth` |
| Rivet signal | `rivet-sdk`, an optional server framework |
| Primary is `contact-center` with a virtual agent signal | `virtual-agent` |
| Primary is `virtual-agent` with a contact center signal | `contact-center` |
| Webhooks or websockets signal | `zoom-rest-api` |
| MCP and REST signals together | `zoom-rest-api` and `zoom-mcp` |

The webhook and websocket rule exists because event channels often pair with REST resource management. Before returning, `buildChain` calls `chain.delete(primary)`, so the primary skill never appears redundantly in its own chain.